**What will actually show up in my bucket if I use the S3 example session store from the Claude Agent SDK for Python? One file per session?**

You'll see many files per session. The S3 reference adapter, `s3_session_store.py`, stores transcripts as JSONL part files with this layout:

```
s3://{bucket}/{prefix}{project_key}/{session_id}/part-{epochMs13}-{rand6}.jsonl
```

Every call to `append()` writes a new part. When the transcript is read back, `load()` lists the parts, sorts them and concatenates them.

Long sessions have a cost. Past 1000 part files, `load()` still paginates correctly, but its latency grows linearly, so consider periodic compaction for sessions of that size. The adapter is reference code that you copy into your project, not a packaged part of the SDK.